`usage.list`, reached through `client.beta.organization.analytics` in the Anthropic Python SDK, queries the Usage and Cost Analytics API on Claude Platform. The call below filters on one workspace ID with `workspace_ids`, groups by workspace with `group_by`, and sets one-day time buckets with `time_bucket_width="1d"`. Each returned row exposes `starting_at`, `group.workspace_id` and `usage.total_tokens`.

```python
import anthropic

client = anthropic.Anthropic()

rows = client.beta.organization.analytics.usage.list(
    starting_at="2026-09-01T00:00:00Z",
    ending_at="2026-09-08T00:00:00Z",
    time_bucket_width="1d",
    workspace_ids=["wrkspc_01JwQvzr7rXLA5AGx3HKfFUJ"],
    group_by=["workspace_id"],
)

for row in rows:
    print(f"{row.starting_at} {row.group.workspace_id}: {row.usage.total_tokens}")
```